**Passing `organization_id` to Get Plugin Marketplace. Sometimes 400, sometimes 404. What's the difference?**

For this parameter, the 400 concerns the format of the value and the 404 concerns the organization that the value names. On `GET /v1/organizations/plugin_marketplaces/{marketplace_id}` in the Claude API's Plugins API, `organization_id` has to be an organization's UUID or its `org_`-prefixed ID, and a value that is neither returns a 400.

For a `read:org_audit` or `read:compliance_org_data` key created for all of a parent's linked organizations, a well-formed value returns a 404 in two cases: the organization is not a child of the key's parent, or the Plugins API is not available there. The Plugins API serves Claude Enterprise organizations only and excludes those with HIPAA readiness enabled.